Nkechi leads a team that shares a pool of leads among its agents. She wants to see who is in that shared pool, check which colleagues belong to her office, and put one new lead on a campaign.

The BoldTrail plugin for Claude supports all three. BoldTrail calls shared lead pools ponds, and the plugin can work with ponds, offices and office members. Its listed tools include `listPonds`, `getPondContacts`, `createPond`, `listOffices` and `getOfficeMembers`. For the new lead, Claude can find Smart Campaigns and assign one to a contact; the listed tools include `listCampaigns` and `assignCampaignToContact`. Nkechi asks in plain language, and the plugin recognizes only the contacts, offices and records associated with her BoldTrail account and role.